# Architecture decision record: a fixed main model for a document-review agent

**Context.** The agent runs a long, thinking-enabled conversation on Claude Fable 5.2 through the Claude API, with prompt caching. Some steps, such as extracting dates from an attachment, could run on a cheaper model.

**Options.** (A) Change the model on the main conversation for those steps. (B) Hand those steps to a subagent on the cheaper model while the main loop stays on Claude Fable 5.2.

**Analysis.** Most mid-conversation changes have a cache-preserving form on supporting models: adding or removing tools, editing the system prompt, sending per-turn reminders and changing `effort`. Two events have none, and option A can trigger both.

The first is the model switch itself. A prompt cache is scoped to one model, so the tools, system and messages caches are all rebuilt.

The second is a dropped thinking block. Thinking blocks leave the cache intact only when the receiving model can read them and they come back unchanged. No model released earlier than Claude Fable 5.2 or Claude Mythos 5.2 can read their blocks, so if the cheaper model is an earlier release, the API drops those blocks on that request. A drop changes the messages cache from the block's position onward and leaves the tools and system caches alone. A history-editing-check `drop_block` has the same reach.

**Decision.** Option B. The main loop keeps one model for its whole life, and cheaper sub-tasks go to a subagent.

**Consequences.** The main conversation keeps reading its cached prefix. Its thinking blocks return to Claude Fable 5.2 exactly as received.